**Q: Are "Code review failed", "Code review timed out" and "Code review declined" just three ways of saying Claude's review crashed?**

No, they describe two different situations on the **Claude Code Review** check run. **Code review failed** and **Code review timed out** mean the review didn't finish. You can run it again by posting `@claude review` as a top-level comment, unless the check run's summary says a new review has been queued automatically, in which case you wait for it.

**Code review declined** means the review didn't run at all. Read the check run's summary and see whether it names a budget or a spend limit. If it does, treat it as a budget skip, and look for Claude's pull request comment beginning with "⚠️ Code review skipped", whose wording gives the reason.